An admin may create a key in the Claude Console just to report costs and end up with a credential that can also read and answer the organization's Safety Cases. This happens with every Console Admin API key created during a time when the organization has the Safety Cases API available, and the access can't be left out. The precaution is to restrict both who may create these keys and who gets to hold them.